Some models think between tool calls only if deprecated extended thinking is combined with a beta, and the set varies by platform. On Microsoft Foundry (hosted on Azure), Claude Haiku 4.5 stands alone in it. Claude Opus 4.5 joins Claude Haiku 4.5 on two other platforms, Microsoft Foundry (hosted on Anthropic) and Claude Models on Google Cloud (Google managed). This set is the Messages API beta tier of interleaved thinking.